A language-practice chat service licenses its Claude-based tutor to training companies. When one client's access was limited and later restored, the service's staff noticed both moments late. The backend developer wants a message in the team's alert channel when such a measure begins and another when it is over.

Organization webhooks were added to the Admin API in beta on October 20, 2026. They have two event types: one for when Anthropic restricts or bans one of the organization's user profiles, and one for when that restriction or ban ends. A user profile identifies the end customer an API request is for, here a training company.

Access is by request, so the first step is contacting the Anthropic account team. The developer then registers the service's webhook endpoint through the `/v1/organizations/webhooks` endpoints, sending the `webhooks-2026-10-07` beta header.